**Q: What does the finished newsletter look like when Claude makes one? Plain text in the chat?**

In Claude Academy's company newsletter example, Claude delivers the digest as an interactive HTML artifact, a web-style publication that you open, view and can share by link. That example, covering October 14-20, contains:

- a lead story with a three-tier headline structure and key metrics
- section navigation for Briefing, Product, Customers, Company and Outlook
- interactive charts made with Chart.js, including a bar chart comparing Q3 and Q4 feature requests and a line chart of customer feedback volume
- article summaries with desk attribution and read times
- metric cards for revenue closed, pipeline status and key numbers
- deal activity cards organized by outcome: closed, pipeline and lost

The example prompt asked for a British newspaper look; without design phrases, Claude may default to more basic formatting.